The values `2026-10-21` and `managed-agents-2026-04-01` both appear in Anthropic's sample call for listing a memory store's versions on Amazon Bedrock, and each goes in its own header:

```
anthropic-version: 2026-10-21
anthropic-beta: managed-agents-2026-04-01
```

The plain date is the value of `anthropic-version`. The string that begins with `managed-agents-` is the value of `anthropic-beta`. The request that carries them is List Memory Versions, a beta GET endpoint of the Claude API, where the two headers are marked optional.